**Q: I'm sitting for California. If I ask the law-student plugin's `bar-prep-questions` skill for Evidence questions, it should check whether I want California rules or majority rules first, right?**

Right. The skill, part of Anthropic's claude-for-legal repository, has a jurisdiction-rule gate with two conditions. The student's jurisdiction must have a state-specific component, such as CA, LA, the NY Law Exam, the FL state essay or VA. The subject must also be one where majority and state rules diverge: Evidence, PR, Civ Pro or Criminal. California Evidence meets both conditions. Claude is then told to ask whether the session is UBE/majority-rule (UBE being the Uniform Bar Exam), state-specific or mixed, and it is told not to default silently.